**Q: My plugin's `env.set` got refused by sec-default in Claude Code. What counts as a "pinned" variable?**

A pinned variable is one that the sec-default mod keeps a person's plugin from setting or unsetting. Any variable that managed settings set in `env` is pinned, with its name matched in any case. `CLAUDE_CODE_PROCESS_WRAPPER` is pinned where managed settings name a launcher with `processWrapper`. So are the variables that decide where a model request goes, what signs it and what is merged into its body, along with fixed lists of policy, sign-in and code-loading variables. A `user`-tier caller, meaning a plugin a person installed, is refused by name, while a built-in's write continues past the user tier. Any unpinned variable is a person's plugin's to set.